To stop Claude from automatically verifying its edits in Claude Desktop's Code tab, open the **⋯** menu in the Browser pane and switch off **Auto-verify changes**. When the menu lacks that item, look under **More settings** there. You keep the preview tools, and Claude still verifies whenever you request it. The file-based way to do this for a project is to add `"autoVerify": false` to `.claude/launch.json`, at the top level next to `version` and `configurations`.